**I run a small nonprofit, and I tend to fire off the same template email to every funder contact. I figure they skim them anyway. Does the grant-rfp-writer skill in Anthropic's Small Business plugin have a view on that?**

It does, and it runs against the template habit. The skill's drafting guidance says that a relationship with a program officer, the person at the funder whom you correspond with, "is a real asset for a nonprofit." It adds that correspondence reading as boilerplate wastes that asset. For your emails, the skill has Claude read the shared voice profile when writing to a program officer, so that the messages sound like your organization.